**Review comments on a plan for migrating a Claude app to a cheaper configuration**

The plan under review tests cells, each a Claude model at one effort level, against an eval with a quality floor. It proposes to begin immediately, switch top-level effort partway through shared Messages API sessions, stop at the first passing cell, and report dollar costs from the eval harness.

**No noise measurement is scheduled.** Please add one before the first cell runs. Repeat the incumbent configuration (the current setup) several times, or compute pass@k over the results files you already have. The floor margin and the rule for promoting a new incumbent both need that number.

**Effort switches inside measured sessions.** Each session whose cost is recorded should use one effort level throughout. A switch can invalidate the prompt cache, and the resulting noise would be charged to the effort setting being evaluated.

**Dollar figures come straight from the harness.** API billing uses exact token counts from the cache breakpoints, and a harness ledger may count cache reads and writes another way. The gap can be material for the very same run. Check the ledger's cache pricing first, and label every cell with its billing basis.

**Stopping early leaves the ceiling unmeasured.** A cost-driven walk never reaches the expensive corner of the grid. If anyone will ask what the best quality would have been, add a single declared reference cell: the top tier at high effort, or the frontier tier above the grid at low effort. Keep it outside the cost walk and label it in the plan. Dropping it is acceptable if the budget is tight.